**Q: I really wanted to try the thing where Claude writes JavaScript to run its tools, but Claude Code tells me it "isn't open to your account yet." Is there anything I can do, or do I just wait?**

That feature is Code Mode, which is experimental, and there are a few steps to try before waiting. They apply to both `it isn't open to your account yet` and `it isn't open to your account in this version`:

1. Update if your Claude Code version is older than v2.1.323.
2. On v2.1.323 or later, check your network connection and start Claude Code again.
3. If the reason is still there, try again another day.

A different reason, `Anthropic has turned it off for now`, calls for updating Claude Code or starting again later.